**Taking Claude out of Outlook on a PC**

An accountant tried Claude in his mailbox during a busy month and now wants it gone. He works in Outlook on Windows and sometimes in Outlook on the web.

Claude for Outlook is an Outlook add-in, and in both clients it is removed from inside Outlook. He selects More Apps on the navigation bar or All Apps on the ribbon, then Add apps. On the Apps page he selects Manage your apps, finds Claude, and selects More options, then Remove.

Classic Outlook can differ. The button after All Apps is Add Apps or Get Add-ins, depending on version or account type. Get Add-ins opens the Add-Ins for Outlook dialog instead of the Apps page, so he removes Claude there. If no removal option appears, his administrator manages the add-in and must be asked to remove it.